Setup questions in Anthropic's claude-for-legal plugins fall into two groups. Matters such as playbook positions, review framework, house style and supervision model are asked separately by each plugin. Company facts are kept in one shared profile and are not to be re-asked once it exists: practice setting, company name, industry, what is sold, size, jurisdictions, regulators, risk appetite and escalation names. This division is laid out in the `cold-start-interview` skill of the `employment-legal` plugin.